**Can I cut a linked customer off at an amount I pick?**

*My plan: watch the usage numbers on the Claude Console's User profiles page and stop a customer once they pass a threshold I set. Reasonable for Claude Platform OAuth linked billing?*

Don't build on those figures for that purpose. The numbers on the User profiles page refresh about once an hour, and an individual request can take a few hours to show up. By the time your threshold appears to be crossed, the customer may have made hours of further requests that aren't counted yet.

In linked billing, which is in beta, the customer's own spend caps are what stop their usage. Use the page to review a profile's requests, tokens and your own spend after the fact.